Long basis, short basis or neutral: that trade assessment, together with the implied repo comparison, is what Claude is instructed to put first in a bond futures basis report from the LSEG Financial Analytics Plugin. Detailed analytics tables come afterward. The report includes a summary table for the future, cheapest-to-deliver (CTD) bond analytics, historical context, and a calculation table of gross basis, net basis and implied repo versus market repo. This output format is set by the `/analyze-bond-basis` command.